**Two extra inheritance levels in the Claude Tag API**

The Claude Tag API (beta, Claude Enterprise organizations only) normally resolves a Slack channel's settings across three levels: the channel, its workspace, and the organization's Slack defaults. Two kinds of channel can have a fourth.

The first is the code channel, a channel that was started from another channel, called its parent. The parent sits between the code channel and the workspace only while it is a public channel in the same workspace. Even then it passes down just two settings: the instructions and the environment.

The second is a channel shared across a Slack Enterprise Grid, where the same channel is also set up under another workspace of that Grid. This level affects `enabled` and nothing else. When the channel and its own workspace both leave `enabled` unset, a `true` stored for the channel under the other workspace wins over the Slack defaults.

That Grid value has a caveat. A read with inherited values reports the `true`, yet in channels shared across workspaces Claude might follow the Slack defaults alone. No response reveals when that happens.

Both extra levels show up in `sources`, the field that names where each value comes from. A parent appears with the type `slack_parent_channel` and a `slack_channel_id`. The same channel under another Grid workspace appears as `slack_grid_channel`, identified by a `slack` field that carries Slack's own `workspace_id` and `channel_id`. The ordinary levels use `slack_channel` with `slack_channel_id`, and `slack_workspace` with `slack_workspace_id`. The `slack_workspace` type also covers settings stored on the workspace's Grid.